**The install example for the Life Sciences Marketplace shows three plugins, so that's the full lineup, right?**

No, there are four. The quick start in the anthropics/life-sciences README gives install commands for only three skills, but its list of available skills for Claude Code includes one more. The four are Clinical Trial Protocol (`clinical-trial-protocol@life-sciences`), Scientific Problem Selection (`scientific-problem-selection@life-sciences`), Clinical Trial Forecast (`clinical-trial-forecast@life-sciences`) and Binder Gauntlet (`binder-gauntlet@life-sciences`). The one missing from the quick start commands is Clinical Trial Forecast, which estimates the probability that a registered clinical trial meets its goal and which runs in Claude Science.